# Troubleshooting: adding an advisor on Claude Managed Agents did not pay off

In an advisor setup, an executor model works on the task and can consult a stronger advisor model. If the pairing disappoints, first count the share of tasks on which a consult took place. Anthropic's runs of the Chartography chart-reading benchmark on Claude Managed Agents landed at both extremes.

**Case 1: the bill rose and the score did not.** The likely cause is a very high consult rate. On August 30, 2026, Claude Opus 5 at low effort consulted Claude Fable 5.1 on 88% of tasks. It averaged 65.0 at $0.47 USD a chart. Fable 5.1 on its own at `medium` reached 67.5, a match within run-to-run noise, and the pairing cost about 1.8 times as much per task. When consults fire this often, test the stronger model by itself.

**Case 2: the advisor is configured but shows almost no use.** Configuration makes the advisor available without ensuring that the executor calls it. Claude Opus 5.5 at `low` effort consulted its Fable 5.1 advisor on 1 task out of 300. Its three runs with the advisor scored 59, 63 and 63, while three runs without one scored 70, 68 and 68.

**Baselines to check either case against.** At `low` effort with no advisor, Opus 5.5 scored 68.7 for about $0.03 USD a chart, Fable 5.1 scored 62.5 for $0.15 USD, and Opus 5 scored 49 for $0.16 USD. For higher accuracy, Fable 5.1 alone at `high`, its default, averaged 80.0 across three runs on October 7, 2026.